**`CLAUDE_BASH_MAINTAIN_PROJECT_WORKING_DIR`**

`CLAUDE_BASH_MAINTAIN_PROJECT_WORKING_DIR=1` disables working-directory carry-over in Claude Code's Bash tool, the tool Claude uses to run shell commands.

```bash
export CLAUDE_BASH_MAINTAIN_PROJECT_WORKING_DIR=1
```

Without it, a `cd` that Claude runs in the main session changes the directory for later Bash commands, but only when three conditions all hold. The command exited 0, it wasn't left running in the background, and it ended inside the project directory or an additional working directory.